**A tunneled server does not answer: where to look**

End-to-end verification of a Helm-deployed MCP tunnel on Claude Platform can fail. The operator starts with the proxy's logs, and repeats the command with `-c cloudflared` for the other container:

```bash
kubectl -n mcp-tunnel logs deploy/mcp-tunnel -c mcp-proxy
```

Whether the trouble involves TLS, connectivity or routing, Anthropic covers its diagnosis in one place. Those three issue types are the scope of the Troubleshooting guide for MCP tunnels, which are in research preview and require an access request.